**Fields of an external key object in a List External Keys response**

An external key object in the example 200 response of the Claude API's List External Keys endpoint (`GET /v1/organizations/external_keys`) has nine fields: `id`, `attachment`, `created_at`, `display_name`, `geo`, `provider_config`, `type`, `updated_at` and `user_profile_id`. The `type` is `"external_key"`, and the sample `id` is `ekey_01SDCCSbTxrXDpWc1phhtcfK`.

```json
{
  "id": "ekey_01SDCCSbTxrXDpWc1phhtcfK",
  "attachment": {
    "type": "attached"
  },
  "created_at": "2024-10-30T23:58:27.427722Z",
  "display_name": "prod-us-key",
  "geo": "us",
  "provider_config": {
    "kms_arn": "arn:aws:kms:us-east-1:111122223333:key/abcd1234-5678-90ab-cdef-000011112222",
    "type": "aws",
    "region": "us-east-1",
    "role_arn": "arn:aws:iam::111122223333:role/anthropic-cmek"
  },
  "type": "external_key",
  "updated_at": "2024-10-30T23:58:27.427722Z",
  "user_profile_id": "uprof_01SDCCSbTxrXDpWc1phhtcfK"
}
```